`ZoomSDKManager::BindEvents()` connects a native Zoom SDK callback to its handler in the C++/CLI example from the Zoom plugin's guide "SDK Wrappers and GUI Integration", in Anthropic's knowledge-work-plugins repository. It uses `std::bind` to assign `onSessionJoin`, a method of the unmanaged singleton `NativeEventHandler`, to the session service's `m_cbonSessionJoin` callback.

```cpp
void ZoomSDKManager::BindEvents() {
    // Use std::bind to connect native callbacks
    ZOOM_SDK::GetSessionService().m_cbonSessionJoin = 
        std::bind(&NativeEventHandler::onSessionJoin, &NativeEventHandler::GetInst());
}
```